The Anthropic Software Directory Policy has an ownership rule for the connections made by Software listed for Claude, including MCP servers, Skill folders, and apps. Developers must verify that they own or control any API endpoint, domain, or user interface their Software connects to, along with any external resources it retrieves or renders. Plugins are an exception: they may connect to any Connector approved in the Software Directory.